A helpdesk technician takes a laptop out of a drawer. Its owner, a developer, has been on leave for months. The technician expected the old coding transcripts to have expired by now, since the organization set a cleanup period, yet they are still on disk.

This is how Claude Code's retention sweep works. The sweep deletes certain local data once `cleanupPeriodDays` has passed, but it runs only when someone starts Claude Code. A computer on which nobody starts Claude Code keeps its data, however long it sits.

Some stored data also stays until someone deletes it, even when the sweep runs. The technician can remove most session data immediately with the `claude purge` command (Claude Code v2.1.288 or later), signed in as that developer. If the laptop is going to someone else, wiping it clears it completely.